**Tracking Playwright-derived code in Anthropic's browser automation demo**

Some files in Anthropic's browser automation demo for Claude were adapted from Microsoft Playwright's code or written with it as inspiration, and every change to those files is recorded in one place. The record lists two JavaScript files, `browser_dom_script.js` and `browser_element_script.js`, along with the Python module `tools/browser.py`. That record is the CHANGELOG.md of the browser-use-demo quickstart in the anthropics/claude-quickstarts repository on GitHub, whose heading reads "Modifications to Microsoft Playwright Source".